**A blind spot of judging one case at a time**

A judge that compares two outputs for a single input has no view of the other cases. A Claude app generating product descriptions could therefore drift toward one style for all of them while every description is rated "better than baseline". The limitation is structural to a per-case pairwise judge. For apps where this could happen, add a programmatic or set-level diversity metric alongside the judge. The failure being guarded against is cross-case mode collapse.